A developer building a language-tutoring chatbot deploys its Python backend to a k3s cluster. The platform team has set the pod up so that it proves its identity with a cluster-signed token, and he wonders what credentials his code must pass to call Claude.

It passes none. With Workload Identity Federation (WIF), the pod's projected service account token is exchanged for an Anthropic access token, and the Anthropic Python SDK takes its settings from the pod's environment: `ANTHROPIC_IDENTITY_TOKEN_FILE`, `ANTHROPIC_FEDERATION_RULE_ID`, `ANTHROPIC_ORGANIZATION_ID`, `ANTHROPIC_SERVICE_ACCOUNT_ID` and `ANTHROPIC_WORKSPACE_ID`. With these in place, the client is constructed without arguments:

```python
import anthropic

client = anthropic.Anthropic()

message = client.messages.create(
    model="claude-opus-5-6",
    max_tokens=1024,
    messages=[{"role": "user", "content": "Hello, Claude"}],
)
print(next(block.text for block in message.content if block.type == "text"))
```

The last line finds the first block of type `text` in `message.content` and prints the reply from `claude-opus-5-6`.